An app that reads across the Zoom Dashboard may need Zoom Rooms details and issues, CRC port usage, chat metrics, client versions, and client feedback and satisfaction. It may also need lists of meetings and webinars, their details and participants, QoS (quality of service) data and summaries, meeting quality scores, sharing/recording details, and feedback collected after meetings and webinars. In the classic OAuth scope list of the partner-built Zoom plugin for Claude, all of these APIs, 28 in total, appear under one scope: `dashboard:read:admin`.